The `@media print` block in the build-dashboard skill, part of Anthropic's Data Analyst plugin, holds five rules that apply when a dashboard is printed. The page background turns white, the container loses its maximum width, and the filters are hidden. Chart containers avoid breaking across pages. KPI cards, the headline number boxes, drop their shadow and gain a thin border.

```css
@media print {
    body { background: white; }
    .dashboard-container { max-width: none; }
    .filters { display: none; }
    .chart-container { break-inside: avoid; }
    .kpi-card { border: 1px solid #dee2e6; box-shadow: none; }
}
```